Leo is setting up Claude Managed Agents self-hosted sandboxes on Kubernetes with the `cma-sandboxes` chart, and he assumes that he needs a certificate authority before the session pods can talk securely to the dispatcher pod.

One self-signed certificate is enough, since it acts as its own CA: the dispatcher serves it and the sandboxes trust it. Its name, in both the CN and `subjectAltName`, must be the Service address inside the namespace, here `cma-dispatcher.cma.svc`.

```sh
openssl req -x509 -newkey ec -pkeyopt ec_paramgen_curve:P-256 -nodes -days 825 \
  -subj "/CN=cma-dispatcher.cma.svc" \
  -addext "subjectAltName=DNS:cma-dispatcher.cma.svc" \
  -keyout tls.key -out tls.crt
kubectl -n cma create secret tls cma-dispatcher-tls --cert=tls.crt --key=tls.key \
  --dry-run=client -o yaml | kubectl apply -f -
kubectl -n cma create configmap cma-dispatcher-ca --from-file=ca.crt=tls.crt \
  --dry-run=client -o yaml | kubectl apply -f -
```

The certificate and key go in the TLS Secret `cma-dispatcher-tls`, and the certificate alone goes in the ConfigMap `cma-dispatcher-ca` as `ca.crt`. Leo must renew it before day 825.